**Why does a million tokens seem to hold less text on Claude Opus 5 than on the Claude models I used before Opus 4.7?**

The tokenizer changed. Claude Opus 4.7 introduced the current tokenizer, which fits fewer words into each token than the earlier one did. On the current tokenizer, 1M tokens is roughly 555k words, or 2.5M Unicode characters. Models before Claude Opus 4.7 fit about 750k words in 1M tokens. A 700k-word collection would be within the old estimate but beyond the new one, so size material for Claude Opus 5's 1M-token context window with the 555k figure. For a 200k-token context, the rough equivalent is 150k words.